A math homework app on the Claude API is tested with 600 word problems produced by a script. The developer spots a problem whose expected answer uses the wrong units and edits it by hand. The next day she finds another, so she starts a list of items to exclude.

For generated cases, Anthropic's eval health checklist says to fix the generator and avoid relying on the filter. The generator is the pipeline that creates the cases, and the filter is any later step that screens out bad ones. Problems in a pipeline's output are symptoms of something upstream. Patching individual items leaves siblings of the same bug, meaning other cases carrying the same defect that nobody has noticed yet.

She should trace the unit error back to the script, adjust the script, and regenerate the cases, which addresses the unseen problems along with the two she found.